**Recipe: Rake tasks for Claude Managed Agents chores**

Repeated maintenance on Claude Managed Agents (beta) fits well in a `Rakefile`. These tasks use the Ruby SDK to look at environments, which are what sessions point to through `environment_id`, to save a session's file, and to remove things.

```ruby
require "anthropic"
client = Anthropic::Client.new

task(:envs) { p client.beta.environments.list }

task(:env, [:id]) { |_, a| p client.beta.environments.retrieve(a[:id]) }

task(:save_output, [:session_id]) do |_, a|
  files = client.beta.files.list(scope_id: a[:session_id], betas: ["managed-agents-2026-04-01"])
  content = client.beta.files.download(files.data[0].id)
  File.binwrite("output.txt", content.read)
end

task(:drop_session, [:id]) { |_, a| client.beta.sessions.delete(a[:id]) }

task(:freeze_env, [:id]) { |_, a| client.beta.environments.archive(a[:id]) }

task(:drop_env, [:id]) { |_, a| client.beta.environments.delete(a[:id]) }
```

`envs` prints the environments, and `env` fetches a single one by its ID.

`save_output` narrows the file listing to one session. It passes the session ID, a value like `"sesn_abc123"`, as `scope_id:` and includes `betas: ["managed-agents-2026-04-01"]`. The entries live in `.data`, and this task takes the first. The download result is not written directly, because `.read` extracts the content that `File.binwrite` saves.

`drop_session` removes one session.

The last two tasks look alike and behave differently. `freeze_env` archives the environment, which makes it read-only while sessions that already exist continue to run. `drop_env` deletes it, and deletion works only when no session references that environment. If a colleague still has a session on it, choose `freeze_env`.